An engineering lead follows an old team wiki page to set up a helper that handles side tasks in Claude Code. The wiki shows a menu for creating one, but on her machine the same command prints only a short message.

The command is `/agents`, and the helpers are subagents, which Claude delegates side tasks to. Its behavior depends on the version. On Claude Code v2.1.197 and earlier, `/agents` opens an interactive interface for creating and managing subagent configurations, which is what the wiki captured. On later versions, `/agents` prints a reminder to ask Claude to create or manage subagents, or to edit `.claude/agents/` or `~/.claude/agents/` directly.

Nothing is broken on her machine. She can write a plain request such as "Create a subagent that reviews our database migrations," or she can edit the files in either of those two directories herself.